**I have a `.lsp.json` already, and now I want language servers in `plugin.json` too. Does one wipe out the other?**

They combine. A Claude Code plugin's manifest, `.claude-plugin/plugin.json`, has an `lspServers` key whose servers are added to those in `.lsp.json`. Replacement happens only on a name clash: a manifest server named the same as one in `.lsp.json` takes its place.

The key accepts the same server map written inline, a path to a JSON file, or an array of those. Inline looks like this:

```json
{
  "name": "my-plugin",
  "lspServers": {
    "gopls": {
      "command": "gopls",
      "args": ["serve"],
      "extensionToLanguage": { ".go": "go" }
    }
  }
}
```

If `.lsp.json` also defines `gopls`, this version is the one used.